Crash rates, subscriptions, ad earnings, users and revenue are figures that the owner of a mobile app or game may want to check, and each is tied to a particular service: Google Play for crash rates, RevenueCat for subscriptions, AdMob for ad earnings, and Firebase/GA4 for users and revenue. A user can put questions about all of these to Claude through Seametric Mobile Analytics, a read-only plugin listed in the Claude marketplace.